Bids built on an out-of-date list of supplier quality requirements are invalid, just as bids built on a superseded drawing are. The stale clause list is the mistake less likely to be caught, since "nobody reads the clause list twice." On that reasoning, revision matters as much for the quality clauses as for the drawing, and Claude is told to quote against the clause list's current revision. The instruction belongs to `quality-clauses.md`, part of the Claude for Manufacturing plugin's supplier-quote-request skill.